**Q: I'm new to managing Anthropic resources with Terraform. Is there a way to read an existing Skill into my configuration?**

Yes. The Anthropic Terraform provider includes a data source named `anthropic_beta_skill` for reading a Skill. Its three arguments are all optional: `betas`, `find_one_by` and `skill_id`. The provider's source address is `anthropics/anthropic`, the only official one, and `terraform init` installs it from the Terraform Registry for any configuration that uses `source = "anthropics/anthropic"`. A provider runs with access to your Anthropic credentials, so one installed from any other address could read them.

```hcl
data "anthropic_beta_skill" "example" {
  skill_id = var.skill_id
}
```

The provider is in public beta, and Anthropic warns that breaking changes may require updates to your configuration as development continues.